A department that regularly turns out decks, reports, analyses, or formatted documents, and that already does its work in apps Claude can reach through claude.ai connectors, belongs near the front of the line once an enterprise pilot has ended. Regular deliverables and existing use of tools with available connectors are the two traits Anthropic tells administrators to prioritize when scaling Claude Cowork, its product for handing multi-step knowledge work to Claude.